A developer comparing Claude Opus versions for an application that sets `tool_choice` to `any` or `tool` finds figures for five models and blanks for two. In ascending order, 406 tokens go to Claude Opus 5, 410 to Claude Opus 4.8, 588 to Claude Opus 4.5, 589 to Claude Opus 4.6 and 804 to Claude Opus 4.7. The blanks are Claude Opus 5.6 and Claude Opus 5.5. These figures size the tool use system prompt, which the Claude API adds when one or more tools are supplied.